Henrik operates a proxy that sits between his developers and Google Cloud, and it passes only headers on an approved list. The morning after an update, Claude Code requests start getting refused at the proxy.

Claude Code 2.1.347 changed Bedrock, Google Cloud and Claude apps gateway requests to carry one more beta header. If a proxy refuses it, there are two ways forward. One is to let the header through at the proxy. The other is to drop the beta headers in Claude Code:

```bash
CLAUDE_CODE_DISABLE_EXPERIMENTAL_BETAS=1
```

The variable drops all of them, not just the new one. Henrik controls the proxy's list, so he lets the new header through. A developer who cannot change the proxy can set the variable instead.